Ingrid writes a newsletter about birdwatching and uses Claude for first drafts. The drafts are accurate, but they do not sound like her, and she spends an hour rewriting the tone and layout each time.

Skills, which add specific behaviors or capabilities to conversations with Claude, are the feature to reach for. They are meant for three kinds of need:

- Adjusting the tone and format of Claude's responses.
- Applying communication patterns based on a person's own writing or preferences.
- Adding specialized capabilities for particular tasks or topics.

For Ingrid, the second use is the closest match: a skill can apply patterns drawn from her own writing. The first use covers the layout she wants for each issue.